Half of a satellite image mosaic is stitched when the background job vanishes. No one at the mapping startup pressed stop, and the developer wants a list of suspects.

With async tools in Claude Managed Agents (beta), that job is a script, and the server closes a script's open calls whenever it ends the script. Apart from your interrupt, it ends one in cases such as these:

* The agent ends the script.
* The server can't resume it.
* The thread's open scripts pass the memory limit that they share.
* The session is at its budget, and a rule at the cap ends it.
* An error of the kind that ends scripts occurs.
* A stop other than the budget fails a workflow run's thread.

At the memory limit, the agent gets an error, and the ended script might not be the one that passed the limit.